The developer of a supply-chain planning agent on Claude Fable 5.1 decides that reasoning from turns four and five was a dead end and deletes those two `thinking` blocks, keeping the ones before and after. All other content is untouched, yet the Claude API's diagnosis header reads `kind=predecessor_missing; pattern=not_applicable`.

In preserved thinking, each block's `signature` records the previous thinking block, and the chain check verifies that link. Removing a block from the middle or changing the order, with the rest of the prefix intact, reports the kind `predecessor_missing` or `predecessor_reordered`.

The replayed thinking blocks must form a contiguous window of the original sequence. Of blocks 1 to 8, dropping from the front (3 to 8) or the back (1 to 6) keeps the window; a gap in the middle doesn't. Any forced strip should be deterministic and recorded, so that it replays identically.